**If a tabular-review column only returns a category or a date, I'm told the supporting sentence from the contract is still captured. Is that true?**

It is. The `tabular-review` skill in the `corporate-legal` plugin of Anthropic's `anthropics/claude-for-legal` repository calls this the "verbatim rule": every column whose type is not `verbatim` also captures the exact quote supporting the answer, stored as a companion field. The answer in the cell is the interpretation, and the quote is the evidence. The skill gives the example of a `classify` cell, one that picks a value from a fixed list, reading "consent not unreasonably withheld". It calls that cell useless without the sentence it came from, because the reviewer's job is to check whether that is the right read.